**Q: Three of us share a Java repo that calls Claude, and we each sign in differently on our laptops. Can one line of client setup cover everyone?**

It can, provided each of you uses a credential source that the Anthropic Java SDK reads from the environment. The default constructor call, `AnthropicOkHttpClient.fromEnv()`, resolves credentials from `ANTHROPIC_API_KEY`, or `ANTHROPIC_AUTH_TOKEN`, or a profile created with `ant auth login`.

```java
import com.anthropic.client.AnthropicClient;
import com.anthropic.client.okhttp.AnthropicOkHttpClient;

AnthropicClient client = AnthropicOkHttpClient.fromEnv();
```

One developer might export an API key, another an auth token, and the third might rely on a login profile, all with this same code. It is the preferred setup for local development, and it means no key is hardcoded in the source.